**Is the Linked label enough to know that billing a customer will succeed?**

It isn't. In Claude Platform OAuth linked billing (beta), a customer can show as **Linked** while your requests get 403 `user_profile_not_billable`. One reason is turning off operator-only authentication. After that, your app's operator service account can't bill the customer alone, and the request has to carry the customer's own access token. If that token has expired, refresh the OAuth tokens before sending.

The customer's organization can also be ineligible or have no billing set up, so ask how it pays for Claude API usage. When the customer is **Linked** and your request is correct, the cause may be visible only to Anthropic. Send the ID of a refused request to Anthropic support, or to your Anthropic account team if you have one.